**Where does a rollout begin?**

A school district's IT manager, Tom, has been told to roll out Claude Code to the in-house software team. His notes mix login questions, spending worries, and lists of commands to block, with no order to them.

Deploying Claude Code for an organization comes down to five decisions, taken in sequence:

1. Choose the API provider, which sets where Claude Code authenticates and how it is billed.
2. Decide how managed settings, the organization's policy, reach developer machines.
3. Decide what to enforce: which tools, commands, and integrations are allowed.
4. Set up usage visibility to track spend and adoption.
5. Review data handling, meaning retention and compliance posture.

Tom's login questions belong elsewhere. SSO, SCIM provisioning, and seat assignment are configured at the Claude account level, and the Claude Enterprise Administrator Guide and the seat assignment support article cover those steps.